**Two provenance types for non-captured messages**

`client_asserted` flags an assistant message that the client sent as conversation history and that could not be matched to a captured response, so its authorship is not verified. `synthetic_marker` flags a record the endpoint generated on its own, such as the `[system prompt content not shown]` message standing in for the system prompt. Both are values of `provenance.type`, the field describing how content was captured, in Claude Enterprise Compliance API transcripts of local sessions, which run on users' machines.